# Troubleshooting: Claude API organization webhook endpoints

An organization webhook endpoint is an HTTPS URL, registered for a whole organization, that Anthropic sends event deliveries to. It is created with the beta operation `POST /v1/organizations/webhooks` on `https://api.anthropic.com`.

## Symptom: the create request returns `404`

A `404` here does not prove that the path is mistyped. Check these causes in order.

1. **The beta header is missing.** Every request must send this line:

   ```
   anthropic-beta: webhooks-2026-10-07
   ```

   Without it, the Claude API answers `404`, exactly as it would if this API did not exist.

2. **The feature is not yet on for your organization.** Anthropic enables organization webhook endpoints for each organization. Until yours has been enabled, a request with the correct header also returns `404`.

There is also an eligibility rule: organization webhook endpoints are not offered to organizations that have HIPAA readiness enabled.

## Symptom: an endpoint exists but nothing arrives

Look at two fields of the endpoint. The first is `state`, of type `BetaOrganizationWebhookEndpointState`, which tells you whether deliveries are sent and takes only the values `"enabled"` and `"disabled"`. The second is `disabled_reason`, which holds text only when Anthropic disabled the endpoint automatically.

| `state` | `disabled_reason` | Meaning |
|---|---|---|
| `"enabled"` | empty string | Deliveries are sent. |
| `"disabled"` | empty string | Your organization disabled the endpoint. |
| `"disabled"` | text | Anthropic disabled it automatically, and the text says why. |

An empty `disabled_reason` is ambiguous when read alone, so check `state` first.